**Q: My job is a batch of unrelated research questions, each answered once and never followed up. Am I right that the "ephemeral" mode of the claude-cookbooks local Docker agent is meant for this?**

Yes, that is the case it is intended for. In the Tier 1 Local Docker setup of the Claude Agent SDK research agent in claude-cookbooks, ephemeral mode means one prompt, one process, then exit. No server is started.

The cookbook recommends it for job-shaped work, and gives batch processing and one-off analysis as examples, where there is no conversation to resume. If you later need the agent to remember an earlier turn, Tier 1 has a second path, hybrid mode, which runs a server and keeps sessions across container restarts.